Seeing `UnsupportedMCPValueError` in an application built on the Anthropic TypeScript SDK means that a Model Context Protocol (MCP) value has no support in the Claude API. Resource links and unsupported MIME types are examples. The beta helpers that throw it are `mcpMessages()`, which converts a prompt's messages, and `mcpResourceToContent()`, which converts a resource into message content. `mcpResourceToFile()`, which prepares a resource for file upload, has no MIME type restriction and accepts any of them.